Let each tool call's own event decide when you confirm it. In Claude Managed Agents (beta), a `user.tool_confirmation` for a subagent's call can be rejected with a 400 error if that call's event hasn't yet reached the session-level stream, also called the primary stream. The dependable approach is to reply as each call's event shows up there, choosing the calls marked `ask`. That mark is the value of `evaluated_permission` (`EvaluatedPermission` in C# and Go, `evaluatedPermission` in Java and PHP).